The scope rule for Claude Fable 5 is a prompt meant to prevent unrequested tidying or refactoring at higher effort settings. Its opening sentences read:

```text
Don't add features, refactor, or introduce abstractions beyond what the task requires. A bug fix doesn't need surrounding cleanup and a one-shot operation usually doesn't need a helper. Don't design for hypothetical future requirements: do the simplest thing that works well. Avoid premature abstraction and half-finished implementations.
```

The task defines the limit on what the model may add, and simplicity is the target within that limit.